Eight rounds of testing came to more than a homebrew club's treasurer wanted to spend on its Claude-powered beer recipe helper. The volunteer developer assumed the project was finished before it began.

The total for an eval hill-climb (change the app, rerun a fixed eval, repeat) is `(N + 1) × R × $X`: baseline plus N rounds, times R reps of each case, times the cost of one pass at one rep. Four levers lower it:

- Plan fewer rounds.
- Run fewer reps.
- Grade with a cheaper judge model.
- Trim to the discriminating cases: rank cases by cross-rep variance in the baseline run, keep the top K, and confirm at the end with the full set on baseline and winner.

Whichever lever the treasurer picks, each round still runs the same set by default, with no silent subsetting.